An editor at a news archive submits a large set of articles to Claude for tagging on Monday afternoon, and her manager asks for the latest time the job could still be running. The developer, Tomás, had been recording his own clock time at submission and adding a guessed margin.

The beta Message Batches API already reports both ends of that window. The object returned by `POST /v1/messages/batches` includes `created_at`, an RFC 3339 datetime string for the moment the batch was created, and `expires_at`, an RFC 3339 datetime string for the moment the batch will expire and end processing. Expiry falls 24 hours after creation. A batch begins processing immediately and can take up to 24 hours to complete, so Tomás can quote `expires_at` as the outer limit. Both fields are plain strings and never null, so they are available in the creation response.